**Q: Just inherited our Claude Enterprise org. How do I buy more seats and get new hires into them?**

Adding seats takes a Primary Owner or Owner login. Click the pencil icon under Seats, enter the new seat counts, review them, and click "Upgrade" to confirm. New seats are prorated.

To put people in those seats, click "Add member", or "Bulk add" if you have several. Enter the person's email address, set the role to User, Admin or Owner, and send the invite. Users provisioned through SCIM from your identity provider are handled differently, since their seats are assigned automatically based on group mappings.